A graduate student in economics has a folder of PDFs and needs their contents in forms he can work with. A draft chapter should become an editable document, a set of tables should become a spreadsheet, and an old talk should become slides again.

The Avanquest PDF API Extension covers this direction of conversion. It is an MCP server, listed in the Claude marketplace, that lets Claude Desktop reach PDF tools via the Avanquest PDF API. Five of its tools take a PDF into another format. For the chapter there is `pdf_convert_to_word`, for the tables `pdf_convert_to_excel`, and for the talk `pdf_convert_to_powerpoint`. If he wants plain text he can look to `pdf_to_text`, and if he wants JSON for a script there is `pdf_to_json`.